**Who creates sessions when there is no browser**

On a chat platform that reaches the server through webhooks, nothing on the client side can create a Managed Agents session. The job moves to the handler, which opens a session whenever a new platform thread appears and remembers which session goes with which thread, using thread metadata or a small table. Reusing the session ID as the conversation ID works only on web. This change is required when moving the Chat SDK × Claude Managed Agents quickstart (`managed-agents/chat-sdk` in anthropics/claude-quickstarts) from its web adapter to a webhook surface.